The `settings` attribute of `anthropic_beta_claude_tag_slack_channel`, the Anthropic Terraform provider's resource for a Slack channel set up for Claude Tag, holds the channel's own settings. The attribute is required, but all six values inside it are optional: `enabled`, `environment_id`, `guest_policy`, `instructions`, `model` and `reply_mode`. This example sets two of them. Of the other four, Terraform clears `environment_id`, `guest_policy` and `model` so they are inherited, while `reply_mode` keeps its current value.

```terraform
resource "anthropic_beta_claude_tag_slack_channel" "example_beta_claude_tag_slack_channel" {
  slack = {
    channel_id   = "C0456EFGH"
    workspace_id = "T0123ABCD"
  }
  settings = {
    enabled      = true
    instructions = "Keep replies short."
  }
}
```